**Redirecting Claude in Slack before work begins**

When Claude takes over a fix described in another Slack thread, the person handing it off may want a chance to change the approach before anything is modified. Claude Tag allows for this through the wording of the request: ask for the plan up front. Ending the handoff with "Post your plan here before changing anything," as in `@Claude read the thread linked below and take over the fix it describes. Post your plan here before changing anything.`, creates a point at which Claude can be steered elsewhere.